Woodworkers enter board sizes into a cut-list planner, and the model works out how to waste the least lumber. The app's author caps the reasoning at a hand-picked number of tokens per job and wants to carry that habit over to Claude Sonnet 5.

The cap relied on manual extended thinking in the Claude API, which looks like this:

```text
thinking: {type: "enabled", budget_tokens: N}
```

Manual extended thinking was deprecated on Claude Sonnet 4.6 and is removed on Claude Sonnet 5, where such a request returns a 400 error.

The replacement is adaptive thinking combined with the effort parameter. The author removes the `thinking` field, which leaves adaptive thinking running by default on Claude Sonnet 5, and then picks an effort level to trade intelligence against token spend. Effort defaults to `high`, and `medium` reduces token usage at some cost in intelligence.